**How to read accounts payable from QuickBooks in the Small Business plugin**

These steps follow Trap 6 of the QuickBooks report traps file that ships with Anthropic's Small Business plugin. Accounts payable (A/P) aging sorts what a business owes its vendors into buckets by age.

1. **Know what the summary does.** `qbo_accounting_get_ap_aging_summary` subtracts each vendor's credits, meaning credit memos, overpayments and returns, inside the aging buckets instead of listing them apart. One vendor with a large credit can pull an entire bucket below zero, and the report's overdue total follows it. The file gives an overdue total of USD -10,976.21 as an example.

2. **Call the detail report.** `qbo_accounting_get_ap_aging_detail` shows each open bill and each credit on a row of its own, with the right sign. Total those rows directly.

3. **Constrain the detail call.** Aging reports overflow the output limit unless they are narrowed. Pass `due_before` to get a date window, or `vendor_name` to get a single vendor.

4. **Get the whole-book figure elsewhere.** The total for all payables is the A/P line on the balance sheet.

5. **Treat a minus sign as a warning.** A negative number anywhere in a summary means credits were netted in. The skill should tell the owner that the vendor holds a credit and should not report negative overdue money.

The file describes this trap as the payables twin of a rule in the plugin's `ap-processor` skill, "a vendor total is a net figure," which applies the same reading to any aging source.